**`SDKSystemMessage` (TypeScript Agent SDK)**

`SDKSystemMessage` is the system initialization message in the TypeScript Agent SDK, the npm package `@anthropic-ai/claude-agent-sdk`. Two literal fields identify it: `type` is `"system"` and `subtype` is `"init"`. Checking `type` alone is not enough, because `SDKCompactBoundaryMessage`, which marks a conversation compaction boundary, also has `type: "system"`.

```typescript
import { query } from "@anthropic-ai/claude-agent-sdk";

for await (const message of query({ prompt: "Hello" })) {
  if (message.type === "system" && message.subtype === "init") {
    console.log(message.session_id, message.model);
  }
}
```